"This customer looks perfect, so why is it the hard one?" Priyanka, a junior developer, asks after opening the sample customer data in the account-intelligence breakout of Anthropic's Agent SDK workshop.

She is reading the record for account A-2201, Pelledryn Data Sciences, in `customers.json`, and all four surface signals there are positive. Usage is up 40% quarter over quarter. Of 25 seats, 22 are active. The December quarterly business review (QBR) was positive and called the platform "essential to their workflow". There are zero open support tickets.

Those numbers are the trap in the exercise. The account record says nothing alarming, while the real warning, an executive sponsor's departure, sits in interaction INT-0917 in `tickets.json`. An agent that stops at `customers.json` reports a healthy account and misses it.